The Content Mapping Reference (`slide-templates.md`), part of the pitch-deck skill in the Pitch Agent plugin of Anthropic's anthropics/financial-services repository, opens with a Template Analysis Process. It tells Claude to analyze a pitch deck template's structure before populating it. The analysis has three steps: first identify all content areas, then note the template's conventions, and finally identify which areas hold instructions and which are output areas meant for content.